**The operating system profile holds the add-in's data**

Wiping a user's profile on a device destroys the Claude add-in's chat history and other stored data unless it was exported beforehand. The reason is location: everything the add-in keeps is inside the signed-in user's operating system profile. Within that profile, the data is divided between local storage and several IndexedDB databases, the two browser storage mechanisms that Claude for M365 uses.